# Worked example: a recurring exec brief with deal-team-summary

An in-house M&A lawyer using the corporate-legal plugin from Anthropic's anthropics/claude-for-legal repository types "deal update", meaning a brief for the exec sponsor. That phrase is one of the listed triggers for the `deal-team-summary` skill, alongside "brief the deal team", "what's the state of diligence" and "summarize findings for [audience]". The skill also applies on the regular briefing cadence.

The material comes from upstream: the skill reads the findings accumulated by the `diligence-issue-extraction` skill.

Because this deal is briefed repeatedly, the skill tells Claude to lead with deltas, meaning what moved. These are new findings, findings upgraded or downgraded in severity, findings resolved (a consent obtained, or an issue clarified away), and movement in coverage. The skill's reasoning is that deal leads care more about movement than state, and it contrasts "Still 12 yellows" with the more useful "2 new yellows, 3 resolved."

The exec template's heading lines, placed after the work-product header and privilege notice, look like this, where VDR is the virtual data room:

```markdown
# [Deal code] — Diligence Brief — [date]

**Status:** [On track / Issues identified / Material findings]
**Coverage:** [X]% of VDR reviewed
```

Material findings come next, capped at 3-5, each a single paragraph on what it is, why it matters to the deal and what the team is doing. Decisions use this line:

```markdown
- [ ] [Specific decision — price adjustment, indemnity ask, walk-away trigger]
  — [who decides] — [by when]
```

A "Since last brief" section follows. If one of those decisions later resolves into a closing condition, it passes to the `closing-checklist` skill and goes on the checklist.